The only person who can edit AWS KMS key policies at a flower-delivery startup leaves at noon, and a developer building its order-status assistant has to decide which setup step needs her in the room. The assistant runs on Claude Platform on AWS and is getting a customer-managed encryption key (CMEK).

The step to schedule before noon is attaching the key to the workspace in the Claude Console. At that moment the platform checks the key with one encrypt call and one decrypt call. A problem in the key policy, the JSON document that says who may use the key, shows up there, and it can appear as a KMS access error. Having the policy editor present lets her review the policy right away.

The developer should also confirm the workspace beforehand, since an attachment can't be undone.